**Ctrl+Z dropped me to my shell instead of undoing my typing in Claude Code**

*Ctrl+Z is supposed to undo what I typed in the prompt. Now Claude Code just vanishes. Did it crash?*

It was suspended, and running `fg` in your shell brings it back. Your memory comes from an older binding. Claude Code 1.0.33 (June 24, 2025) added prompt input undo on Ctrl+Z and on the vim `u` command. Version 1.0.44 (July 7, 2025) reassigned Ctrl+Z to suspending Claude Code and put prompt undo on Ctrl+U. Three days later, 1.0.45 (July 10, 2025) moved undo again, to Ctrl+_, so it wouldn't break existing Ctrl+U behavior and would match zsh's undo shortcut.

```
fg
```

As of 1.0.45, then, Ctrl+Z suspended the program and Ctrl+_ undid prompt input.